**`message_start` to `message_stop`: an example stream with a citation**

`message_start` opens a streamed Claude Messages API response, and `message_stop` closes it. With citations enabled, an example stream containing one content block runs in this order:

```text
message_start
content_block_start
content_block_delta   (delta type: text_delta)
content_block_delta   (delta type: citations_delta)
content_block_stop
message_stop
```

The third event adds answer text such as "According to...", and the fourth adds one citation, meaning a reference to the document passage behind a claim. Both middle events have the same event type, so only the `type` inside `delta` separates new text from a new citation.